`Authentication failed` is the message on the `401` `authentication_error` returned when Anthropic rejects a Microsoft Entra token during Workload Identity Federation. The response is opaque, so look up the deny reason in the Claude Console's authentication history at `https://platform.claude.com/keys/workload-identity?tab=history`. Then decode the Entra token and work through the most common Azure-side causes: an issuer mismatch, a token lifetime the issuer does not accept, an audience mismatch, and a claim name mismatch.